Sometimes a deck, doc or sheet made in Claude has to go somewhere else, to a place that needs a file rather than a page Claude hosts. In that case, save the artifact as a file in whatever format the receiving side uses, such as Word for a doc. The option that does this is Export, which you find under Share or in the artifact's title menu.